# Design note: API tracing for a long-context research assistant

**Goal.** Our assistant sends Messages API requests that can fill a 1M-token context window and use web search. We want to know why some runs are slow or fail, and to build evals from real traffic.

**What the Claude API records.** OpenTelemetry tracing represents each step of a request as a span. Beneath the `anthropic.messages.create` server span, every model request gets an `anthropic.model_request` span. Each use of a server tool or MCP connector tool that the API runs gets a tool span, for example `anthropic.tool_use web_search`. This lets us separate search time from model time.

**Content mode.** We choose Full content. It adds prompts and responses to everything in Metadata only, which is what reading conversations and building evals require.

**Size.** A full 1M-token context window takes about 4 MB of span content. Our observability platform accepts payloads that large, so we raise the limit to keep prompts and responses whole; removing it is also possible. When adding the destination (the export target) in the Console, we set **Span content** to **Full content**, then enter **Maximum content size in MB**, found under **Advanced** in the **Traces** section. Should the platform or a proxy in front of it start rejecting large requests, the limit comes down.

**Retention behavior of the platform.** Zero data retention doesn't rule out Full content: for Messages API requests under it, exported content stays only in the API's memory until delivery to the destination. Claude Managed Agents, which this design doesn't use, is ineligible for zero data retention, and OpenTelemetry makes no change to its retention.